The default transcript view setting, added for Code sessions in Claude Desktop v1.52386.0 (2026-09-10), decides which view new sessions open in: Normal, Thinking, or Verbose. Users choose it in Settings > Claude Code, or make the current view the default from a session's Transcript view menu. The choice syncs between the desktop app and claude.ai.